**A test assertion that fails on `"high"`**

A test that saves a Claude Managed Agents agent with the level `"high"` and then expects the same string in the response will not match. The create and update responses report the level as an object, `{"type": "high"}`, even when the request used the short string. Both spellings are valid input, so the request can stay as written and the assertion should compare against the object's `type` value. The field with this behavior is `effort`, found inside the agent's `model` object.